**What https://claude.ai/lti/launch is used for**

The address `https://claude.ai/lti/launch` is entered in two places when an administrator sets up Canvas to work with Claude for Education. It is the value for the Redirect URIs field, and it is also the value for the Target Link URI field. Both fields belong to the Claude LTI Developer Key, the LTI 1.3 key created in Canvas at Admin -> Developer Keys.